A wedding-planning app running `claude-sonnet-5-5` has gathered a couple's guest count, season, and budget. The developer wants to explore a barn venue and a rooftop venue separately without either discussion leaking into the other.

If the chat runs on message threads (a beta feature that keeps the conversation on the server so later turns send only new messages), the SDK helper's fork method fits. It copies the conversation, the fields, and the request options, and it makes no request. The copy's first turn sends the full conversation in a new create request, and the two threads are independent afterward.

```python
rooftop = thread.fork()
```

C# and Go use `thread.Fork()`, PHP uses `$thread->fork()`, and Ruby uses `thread.fork`. A fork always starts from the whole conversation, so it can't branch from an earlier response.